Humach, a provider of customer experience solutions, automated about 20% of calls, according to the Claude customer case study on the company. The automation came through customers adopting AI-powered self-service options that Humach built on Claude in Amazon Bedrock. In its summary of results, the case study presents this outcome as a 20% increase in customer support call automation.